A research coordinator starting a trial plan received follow-up questions, while a coworker with a different product received none. He wants to understand what in his description prompted them.

The Clinical Trial Initialization Skill, which opens the clinical-trial-protocol skill in Anthropic's anthropics/healthcare repository, lists five situations that call for clarifying questions in its Step 2.6:

- The intervention description is vague or missing technical details.
- The intended use could apply to multiple different clinical scenarios.
- It is unclear what the primary clinical objective should be.
- The patient population or disease stage is ambiguous.
- Key information about how the intervention works is missing.

The intervention here is the device or drug being studied. He can compare his text with the list. If he wrote "adults with the disease" without naming a stage, for example, the fourth item may apply. Clear, complete information means the questions should not be asked.